A research software engineer, Hana, is moving her lab's repository from a stored API key to keyless sign-in. She added the new inputs to the workflow and left the old key line in as a fallback, expecting it to matter only if the new method failed.

Claude Code Action does not treat it that way. When `anthropic_api_key` or `claude_code_oauth_token` is set alongside the Workload Identity Federation inputs, the static credential takes precedence and federation will not be used. The setup guide therefore says not to set either of them together with the federation inputs.

Hana deletes this line from the step's `with:` block:

```yaml
anthropic_api_key: ${{ secrets.ANTHROPIC_API_KEY }}
```

She keeps `anthropic_federation_rule_id`, `anthropic_organization_id` and `anthropic_service_account_id`, so the action authenticates by exchanging the workflow's GitHub OIDC token for a short-lived Anthropic access token.